**Quick eligibility checklist, please: what has to be true before claude.ai can use our private MCP server over an MCP tunnel?**

Three conditions apply. First, your organization must be on the Claude Enterprise plan, the only plan that offers MCP tunnels in claude.ai. Second, Anthropic must turn tunnels on for your organization specifically. Nobody inside the organization can enable them, so ask your Anthropic account team and include the organization ID shown under **Organization settings > Organization and access**. Third, your compliance configuration must allow them, because some configurations, the HIPAA configuration among them, exclude tunnels.

Once access is granted, members with the Owner or Primary Owner role see **Tunnels** in **Organization settings**. An MCP tunnel lets you add a private Model Context Protocol (MCP) server as a custom connector.